Lecture recordings are the raw material for a study-notes tool, which grabs 1920×1080 frames and asks Claude where the whiteboard equations are. The developer embeds each frame as base64, marks its image block with `"transformations": {"oversized_image": "error"}` so that nothing is shrunk unnoticed, and sees the first call fail.

On a standard-tier Claude model, that frame exceeds the image limits, so the Messages API returns a 400 `invalid_request_error`:

```text
messages.0.content.0: image dimensions 1920x1080 exceed the maximum image size of a model named on this request and would be downsized to 1456x819; scale the image to at most 1456x819 or set the image's oversized_image setting to "downsize"
```

The prefix `messages.0.content.0` gives the image's position in the request, and 1456x819 is the size to scale to. The outcome depends on the model's resolution tier: the same 1920×1080 frame fits within the high-resolution tier's limits.